**Once `setup init` finishes, do I still upload the CA certificate and fetch the MCP tunnel token on my own?**

Neither step is left for you. For MCP tunnels on Claude Platform (research preview), `setup init` first attaches to an existing tunnel or creates one. It then generates a CA (certificate authority) and a server certificate, registers that CA, and retrieves the tunnel token. All outputs are written to the destination named by `--output`, which is either a directory (`dir:/path`) or a Kubernetes secret (`k8s-secret:NAME`).

Look in that destination for the results of the run. The certificates that the setup component generates already meet the tunnel certificate requirements, which you have to handle yourself only when issuing certificates through your own PKI.